The beta header `managed-agents-2026-04-01` applies to Claude Managed Agents, GitHub repository access included. The feature has beta status on three platforms: the Claude API, Claude Platform on AWS, and Claude Models on Google Cloud (Anthropic managed). Managed Agents is not eligible for zero data retention (ZDR), with one exception for self-hosted Managed Agents under Legacy ZDR. Each session is a stateful resource, and its transcript stays stored until you delete it.